**Q: I've been reorganizing docs in the Zoom plugin: moved a few, renamed a couple, added one. What cleanup is expected before this merges?**

Four items in the maintenance checklist of the Zoom plugin in anthropics/knowledge-work-plugins concern this kind of work:

- After moving or renaming docs, update the cross-links from the relevant parent `SKILL.md` files, the entrypoints of the skill directories.
- After any refactor or version update, remove dead links and stale product claims.
- Make sure every new markdown file is reachable from at least one parent navigation file.
- Track deprecations and renames explicitly, so that future updates remain migration-safe.

For your change, that means fixing links to the moved files, linking the added one, and recording the renames.